Shortly after nine, three analysts message a night-shift network technician who is about to go home: Claude Desktop isn't responding for any of them. Before combing through proxy logs, he wants to know whether the trouble is on his agency's side or Anthropic's.

His agency uses Claude Desktop connected to Claude for Government, and that service's status is published on [status.claude.com](https://status.claude.com). He opens the site and looks at the entry under Claude for Government, which is where its status appears. If he still has a problem to report afterward, the agency's administrators can contact their Anthropic representative or use the **Support** link in the footer of the admin portal, the browser-based console found at the agency's Claude for Government address followed by `/gateway`.